**Q: GPLv3: what counts as changing a program, and which works fall under the license?**

Two definitions in the GNU General Public License version 3 answer this. To "modify" a work means to copy from or adapt all or part of it in a fashion requiring copyright permission, other than making an exact copy. The result is called a "modified version" of the earlier work or a work "based on" it. A "covered work" is either the unmodified Program or a work based on the Program, where "the Program" is any copyrightable work licensed under the license. These definitions appear in the GPL text that the anthropics/skills repository reproduces in `THIRD_PARTY_NOTICES.md` for FFmpeg 7.0.2.